An exporter for a data-analytics team collects the charts and documents produced in Claude conversations. Its author has been adding a new error branch for each wording of 404 that appears, and the list keeps growing.

In Anthropic's Compliance API, these `not_found_error` messages vary with the endpoint, the ID's form and what is missing:

| Endpoint | Message |
| --- | --- |
| Generated-file metadata | `Generated file not found` |
| Generated-file content | `Generated file content not found` or `File content not found` |
| Either generated-file endpoint | `File not found` or `Chat conversation not found` |
| Either artifact endpoint | `Artifact version not found` |

A generated file is one that a tool produced. All of these messages share one fix, so a single branch is enough: look up the chat the ID came from with Get chat messages and decide from that chat's state.